An agent of the `coordinator` type in Claude Managed Agents (beta) can do two things with other models and agents: delegate tasks to subagents that you list, and consult an advisor model for guidance. It can't start workflow runs, where a workflow is a program that runs many agents in the background and combines their results. It also can't define subagents itself. Both abilities belong to the `multiagent_20261001` type. The API accepts either value for `multiagent.type`, except on Amazon Bedrock, which takes only `coordinator` and has no advisor models.